**Q: What fields do I get inside `slack_grid_channel.slack` on the Claude Tag Slack channel resource, and what format are they?**

There are two, both read-only Strings. In the Anthropic Terraform provider's `anthropic_beta_claude_tag_slack_channel` resource, `slack_grid_channel` is one of the settings levels reported under `sources`, and its nested `slack` object contains:

- `channel_id`: Slack's identifier for the channel. It starts with `C` or `G`, such as `C0456EFGH`.
- `workspace_id`: Slack's identifier for the workspace the channel is in. It starts with `T`, such as `T0123ABCD`.

For the `enabled` setting, the full paths are:

```
sources.enabled.slack_grid_channel.slack.channel_id
sources.enabled.slack_grid_channel.slack.workspace_id
```

The same pair of attributes appears under `sources.environment_id.slack_grid_channel.slack` and `sources.guest_policy.slack_grid_channel.slack`.